**Our platform group maintains production pipelines in version control. Does Anthropic have something aimed at that kind of work?**

Claude Code is the match. It is Anthropic's command-line interface for software engineering teams, it runs in the terminal and the IDE, and it is best for agentic software engineering inside a repository. According to Anthropic's Claude Science product guide, in life sciences it supports scientific computing, biostatistics programming and platform groups that build and maintain production pipelines and internal tools under version control. The guide's example task for Claude Code is migrating or refactoring large codebases.